**Why can't I find the prompt for a workflow run thread on the main stream of my Claude Managed Agents session? I wanted to extract a task label from it.**

The prompt stays on the run thread's own stream, where it is the first `agent.thread_message_received` event. In Claude Managed Agents (beta), it is written by the workflow, a program that the primary thread's agent writes and the server runs.

On that event, `from_session_thread_id` holds the primary thread's ID, and the API doesn't set `from_agent_name`, so your code shouldn't expect a value there.

Drop the label extraction, though. The API doesn't guarantee the prompt's text, so don't parse it. To tie a thread to its run, use the `workflow_run_id` on its `session.thread_created` event instead.